After weeks of narrowing, Kenji, an associate at a boutique bank, has twelve potential buyers that his client has approved. On Monday he has to start calling and writing, and he has company names without any people attached.

The Grasp plugin for Claude, a set of deal-work workflows in the Claude marketplace, includes the `finding-contacts` skill for this step. It deals with person-level outreach contacts: work emails, phone numbers, person LinkedIn profiles, and CEO, CFO, founder or owner contacts. Two conditions define when it is used. The user has to ask for such contacts explicitly, and the request concerns a selected set of Grasp companies or buyers. Kenji meets both if his twelve buyers are in Grasp and he states what he wants, for example the work emails and phone numbers of the CFO at each one.